## Federation Issuers in the Claude API

Among the Claude API's Organization endpoints, five operations manage federation issuers. They belong to workload identity federation, abbreviated WIF in the title of the related guide, "Manage WIF with the Admin API". All five live under the path `/v1/organizations/federation_issuers`.

Two operations address the collection as a whole. Create Federation Issuer is a `POST` to the base path, and List Federation Issuers is a `GET` to the same path. The other three address one issuer, identified by its `federation_issuer_id`: a `GET` retrieves it, a `POST` to the identical path updates it, and a `POST` to the `/archive` sub-path archives it.

```
POST /v1/organizations/federation_issuers
GET  /v1/organizations/federation_issuers
GET  /v1/organizations/federation_issuers/{federation_issuer_id}
POST /v1/organizations/federation_issuers/{federation_issuer_id}
POST /v1/organizations/federation_issuers/{federation_issuer_id}/archive
```

Because creating, updating and archiving all use `POST`, the path is what tells them apart. With no ID, the request creates an issuer. With an ID, it updates that issuer. With an ID followed by `/archive`, it archives the issuer.

### The credential

Each of these five operations requires an OAuth access token with the `org:admin` scope. Admin API keys are not accepted, and that holds for the two read operations as much as for the three that make changes. The token can come from either of two places. One is the login command with the scope requested:

```
ant auth login --scope org:admin
```

The other is a workload identity federation rule. A caller that holds only an Admin API key therefore has to obtain an `org:admin` token by one of these routes before it can list, read, create, update or archive an issuer.